Pop-up gallery spaces are sublet through a marketplace whose Python developer sends each partial summary of a long sublease as its own message, building a fake conversation for Claude to wrap up.

In Anthropic's meta-summarization example for the Claude API, the combining request needs only one system prompt and one user message. The list `chunk_summaries` holds the per-chunk summaries, concatenated inside tags:

```python
final_summary_prompt = f"""
...
<chunked_summaries>
{"".join(chunk_summaries)}
</chunked_summaries>
...
"""

response = client.messages.create(
    model=model,
    max_tokens=max_tokens,
    system="You are a legal expert that summarizes notes on one document.",
    messages=[
        {"role": "user", "content": final_summary_prompt},
    ],
)

return next(block.text for block in response.content if block.type == "text")
```

The dots mark the remaining instructions. `client` is `anthropic.Anthropic()`, and the defaults are Claude Opus 5.6 (`claude-opus-5-6`) and `max_tokens=16000`. The last line walks through the response's content blocks and returns the text of the first block whose type is `"text"`.